Seven tools in two similarly named families appear in one Claude connector for the OKX exchange. The `dcd_` family holds `dcd_get_products`, `dcd_get_orders`, `dcd_get_order_state` and `dcd_get_currency_pairs`, while the `dca_` family holds `dca_get_orders`, `dca_get_sub_orders` and `dca_get_order_details`. The read-only plugin that lists all seven in the Claude marketplace is OKX-Global-ATK-Simple.